The ZDR status of the Messages API comes with a one-line description of its scope: "Standard API calls for generating Claude responses". ZDR stands for zero data retention, and the Messages API is Claude Platform's way of prompting a model directly through `/v1/messages`. A basic request that sends a user message and receives Claude's text in return is a call of that kind. The status is "Eligible", qualified by restrictions for a set of models called Covered Models.